**run_prompt, run_test_case and run_eval**

`run_prompt`, `run_test_case` and `run_eval` are the three Python functions that make up the example evaluation pipeline in the Claude Academy course "Claude with Amazon Bedrock". Each has one responsibility. `run_prompt` merges a single test case into the prompt template and returns Claude's output. `run_test_case` calls `run_prompt` and grades the result. `run_eval` processes the whole dataset by calling `run_test_case` for every case. They are functions that the developer writes, and they nest like this:

```python
results = run_eval(dataset)         # whole dataset
result = run_test_case(test_case)   # called inside run_eval
output = run_prompt(test_case)      # called inside run_test_case
```